A wine-pairing app's assistant looks up vintage notes online, but one winery's site never comes back in its research. The developer has been inspecting the container for a cause.

In Claude Managed Agents (beta), `web_search` and `web_fetch` do not run in the sandbox. They run on Anthropic's servers. The limits to check are these:

1. The tool's own domain list. Each of the two tools has one.
2. The organization's web search and web fetch settings in the Claude Console.
3. The environment's allowed hosts, if the agent uses a `limited` cloud environment. These limit both tools.

The app uses a `limited` cloud environment, so all three apply, and the developer checks each for the winery's domain. For `web_fetch` there is one more condition: the URL must already have appeared in the session.